Elena's HR-tech team has a main agent, a helper agent for recruiting, and two Python programs: a quick budget calculator and a candidate scorer. She is unsure where to store them and which agent should be told about which.

A Claude Agent SDK agent runs Python scripts through its Bash tool. The Claude Cookbook tutorial "The chief of staff agent" (September 12, 2025) says to place the scripts somewhere the agent can reach, such as `chief_of_staff_agent/scripts`, and add context on what they are and how to call them. The location of that context depends on the user of the script. Scripts meant for the main agent are described in `CLAUDE.md`, its persistent instructions file. Scripts meant for a subagent, a specialized agent that the main one coordinates, are described in that subagent's own MD file. Elena documents the calculator in `CLAUDE.md` and the scorer in the recruiting subagent's file.